**Design note: a shared Claude Code permission setup for one repository**

*Goal.* Every developer who clones the repository should start Claude Code with the same configuration.

*Distribution.* We check the `.claude/` directory into the repo, covering CLAUDE.md (the project instructions loaded each session), commands and MCP config. Anyone who clones it receives that setup automatically. Skills wanted by other teams can be packaged as a plugin and installed with `/plugin`.

*Blocking secrets.* Claude Code opens only the files a task calls for and does not scan the entire repo. For a hard block on `.env` files, we add a Read deny rule to `.claude/settings.json`:

```
"Read(.env*)"
```

A denied file stays unreadable even when a developer asks for it by accident.

*Writing allow rules.* Persistent approvals live under `permissions.allow` in the same settings file. A wildcard rule sometimes fails to match, so we build rules incrementally instead of guessing at patterns. The order is to approve the commands interactively, look at what was written to settings, and only then generalize.

*Permission mode.* Developers cycle through modes with Shift+Tab. In `acceptEdits` mode, file edits proceed with no prompt. Claude still asks first in three cases: running shell commands, making network calls, and touching anything outside the working directory. A developer who wants tighter control than that should remain in default mode.